**Q: My tool reads a Claude Tag setting, waits for a person to approve the edit, and then writes it. What happens if a colleague's script changed that setting in between?**

Your write overwrites theirs. The Claude Tag API (beta, Claude Enterprise only) has no preconditions on any request, so you can't say "apply this only if nothing changed since I read it." With sequential writes to one setting, or to one Bundle's instructions, whichever arrives last is what remains.

Timing changes the outcome in one case. If the colleague's change lands while your request is still running, your request can fail with a `409` conflict error. That error doesn't cover the approval wait: a change that finished before your request started is simply replaced.